**Which cost number goes on the invoice for a multiagent session?**

*I'm using the Go SDK with Claude Managed Agents. Every thread in my multiagent session has `Usage.ListCost`, so I plan to sum those and bill internally from the result. Is that equivalent to the session total?*

No. Use the session's own `ListCost`, because that figure is the authoritative one. Each thread does carry `ListCost` and `ActiveSeconds` in its `Usage` (the API names are `list_cost`, `active_seconds` and `usage`, and Java and PHP use `listCost` and `activeSeconds`). Two things keep the thread numbers from summing exactly to the session's: each one is rounded independently, and none of them includes the session's running-time cost. C# uses the same capitalized names as Go. Managed Agents is in beta.